**Q: Bytes, text, lines: can I pick the unit when reading a Claude API response body piece by piece in Python?**

You can. A response opened with `.with_streaming_response` in the Anthropic Python SDK has three methods for consuming the body in pieces: `.iter_bytes()`, `.iter_text()`, and `.iter_lines()`. Open the response in a context manager, which is required, and loop over the method that you want:

```python
from anthropic import Anthropic

client = Anthropic()
with client.messages.with_streaming_response.create(
    max_tokens=1024,
    messages=[{"role": "user", "content": "List three rivers"}],
    model="claude-opus-5-6",
) as response:
    for line in response.iter_lines():
        print(line)
```

With the async client, the block opens with `async with` and the loop becomes `async for line in response.iter_lines():`. The same `async for` form applies to the other two `iter_` methods. These pieces come from the HTTP body; streaming Claude's output as events is a different feature.